**I assumed any status in the Claude Enterprise MCP tunnel proxy log comes from my own MCP server. Now I'm looking at a `421`. Is that my server's doing?**

Look it up among the proxy errors. At the routing stage, where the proxy passes a request to your MCP server, `mcp-proxy` logs one of two things: `request completed` along with your server's status, or a proxy error. The proxy errors cover `421` and redirects. A `404` has its own hint: it can mean the path in the connector URL is wrong, so check that URL. Routing is the third point of failure to check, after the tunnel client's connection to Anthropic and the TLS handshake.